The `custom-connector` skill belongs to Claude for Manufacturing, a reference-implementation plugin in Anthropic's `anthropics/claude-plugins-official` repository. It instructs Claude to print every document it produces in full in the reply. An extra copy may be saved as Word or Excel, never as `.txt`, but a file in place of the reply is not allowed. The skill's reasoning is that a document existing only on disk has been neither seen nor checked. One exception applies: the connection plan is saved and named, and it is printed in full only when no file can be written.